**Q: Am I right that a /math-proof:siege run writes its files under the folder I launched it from unless I say otherwise?**

Yes. The siege skill of the math-proof plugin for Claude Code keeps its work in a run directory called DIR, which defaults to ./math-proof-run under the current directory. To choose another location, give DIR as a setting at the start of the message, before the problem, and quote the path if it contains spaces:

```
/math-proof:siege DIR=run-directory <problem statement>
```

Whichever directory is in force, the skill has Claude use DIR's absolute path throughout the run.